After launch, the developer of a birdwatching log notices that her own Claude login carries a different user identifier in production than it did in staging, and she suspects a bug. It's expected behavior in Sign in with Claude (a Beta Service).

The identifier is the ID token's `sub` claim. It stays the same every time a person signs in to one OAuth app, but each app receives a different `sub` for the same person. That includes a developer's own test and production apps, so a `sub` saved from the test app won't match in production.

Within one app, `sub` is the lookup key. After validating the ID token, the back end searches for the account by `sub`, not by email address. If an account has that `sub`, the app starts its own session for the user.